**My app forwards chat messages from end users to a Managed Agents agent that has a refund tool. A user typing "refund me" shouldn't be enough to trigger it. Which policy?**

Give the refund tool a `permission_policy` of `always_ask`. In Claude Managed Agents, which is in beta, each tool carries its own `permission_policy`, and `auto` is the recommended value for most of them. Two situations call for `always_ask` instead:

1. The tool changes something outside the sandbox and you can't undo the change.
2. Text relayed from an end user should not, on its own, make the tool run.

Either condition is sufficient. Your description matches the second, and if a sent refund can't be reversed, it matches the first as well. Run your other tools through the same two checks.